# The `setup-zoom-webhooks` Skill in the Zoom Plugin

Anthropic's GitHub repository anthropics/knowledge-work-plugins contains a partner-built Zoom plugin, a Claude plugin for planning, building and debugging Zoom integrations. One of its skills is `setup-zoom-webhooks`, written as `/setup-zoom-webhooks`. A webhook here is a Zoom event delivered over HTTP to an endpoint that the developer runs, and this skill is the plugin's reference for that mechanism.

## Place in the plugin

The skill calls itself background reference for Zoom event delivery over HTTP. Its instruction to Claude sets an order: prefer the workflow skills first, then consult this skill for the details of verification, subscriptions and delivery. Its description says the same thing from another angle. The skill is meant for use after a request has been routed to an event-driven workflow, when the work involves subscriptions, signature verification, delivery handling, retries or event-type selection.

## Trigger phrases

Five phrases are declared as the skill's triggers:

```yaml
triggers:
  - "zoom webhook"
  - "webhook signature"
  - "x-zm-signature"
  - "event subscription"
  - "recording completed webhook"
```

Two of them concern signatures, `x-zm-signature` being the name of the header in which a Zoom webhook request carries its signature.

## What has to exist first

The skill lists three prerequisites for receiving Zoom webhooks. The Zoom app must have Event Subscriptions enabled. An HTTPS endpoint must be available to receive the webhooks. A webhook secret token is needed for verification. For help with authentication, the skill refers the reader to the `zoom-oauth` skill, which handles OAuth setup.